**We render the chat window straight from the `messages` array, one source of truth. A colleague says that breaks with model fallback. Is she right?**

She is, if your requests enable Resumable Messages, the Claude API beta that uses the `resumption-2026-10-08` header. When another model takes over a refused turn, a `fallback` block marks the handover, and from there the two views diverge. Text from the refusing model with no tool result after it is started again by the other model after that block. Your screen should drop the earlier copy, while `messages` must still hold it, because complete blocks go back to the API as received. One workable design keeps the array untouched and applies a filter at render time that leaves out the superseded text.